**`CLAUDE_CODE_ENABLE_TASKS=0` in Claude Code**

Setting `CLAUDE_CODE_ENABLE_TASKS=0` makes Claude Code provide the `TodoWrite` tool in place of the four Task tools: `TaskCreate`, `TaskGet`, `TaskUpdate` and `TaskList`. Without the setting, the four Task tools are what Claude Code provides. The choice applies wherever task-tracking tools are available. In Claude Code v2.1.268 and later (TypeScript Agent SDK v0.3.268 and later), that is by default Claude Opus 4.7, Claude Sonnet 4.6, Claude Haiku 4.5 and earlier models, while other models require opting in.

```bash
CLAUDE_CODE_ENABLE_TASKS=0
```